**Copying repository paths straight across**

In the repository of a crossword-building app, the agent's instructions live at `docs/SKILL.md` and its word list at `data/words.txt`. A developer plans to reuse those paths when publishing them with the Anthropic Terraform provider's `anthropic_skill` resource, which publishes a folder of files as a skill.

Those paths break the resource's layout rules. The `path` of every `file` block must begin with one shared top-level folder. `SKILL.md` must sit directly inside that folder, and the folder's name must match the `name` in the `SKILL.md` frontmatter. Only `path`, the location within the skill, follows these rules, so `source` can keep pointing at the files on disk. With `name` set to `clue-writer` in the frontmatter:

```hcl
file {
  path   = "clue-writer/SKILL.md"
  source = "docs/SKILL.md"
}
file {
  path   = "clue-writer/words.txt"
  source = "data/words.txt"
}
```